# Does the Cottages plugin fit your trip? A decision guide

Cottages is a plugin, an add-on for Claude, found in the Claude marketplace. The questions below test a planned holiday against the claims in its listing.

**Is the destination in the UK?** The plugin's stated purpose is discovering UK holiday cottages, and its description opens with "Find cottages in the UK!" No other country is mentioned.

**Sea or fields?** Either setting is in scope, since the listing says it helps find the right cottage across both coast and countryside.

**How large is the party?** The listing describes a span with "romantic hideaways" at one end and "big family stays" at the other.

**What information matters for the choice?** For someone weighing cost and other guests' opinions, the listing promises "clear pricing, verified reviews." It also says users can discover real availability and compare their favourites.

**Should searching and booking happen together?** According to the listing they can: checking availability, comparing cottages and booking are presented as happening in one place.

**Which tools does the plugin bring to Claude?** There are two, named `search-cottages` and `send_feedback`. The listing shows these names under its Tools heading and adds no further detail about them.

A traveller whose answers point to a UK cottage stay can add the plugin from claude.com/marketplace/plugins/cottages with the "Add to Claude" link. The statements about pricing, reviews and availability are the listing's own descriptions of the service.